`demo_compact`, the sample Python compaction function in the Claude Cookbook (published March 20, 2026), begins by rendering the conversation to a transcript according to block type. String content and `text` blocks become `[role] text`. A `tool_use` block becomes `[role→tool] name(input)`. A `tool_result` block becomes `[tool_result]` followed by the first 200 characters of its body, and `json.dumps` serializes any body that is not a string.

```python
if bt == "text":
    lines.append(f"[{role}] {block['text']}")
elif bt == "tool_use":
    lines.append(f"[{role}→tool] {block['name']}({block.get('input', {})})")
elif bt == "tool_result":
    body = block.get("content", "")
    body = body if isinstance(body, str) else json.dumps(body)
    lines.append(f"[tool_result] {body[:200]}{'…' if len(body) > 200 else ''}")
```

Here `bt` is the block's `type` and `role` is the message's role.